# Annotated lookup table: from `product_surface` to endpoint family

The Compliance API, whose session endpoints serve Claude Enterprise organizations, labels each session with a `product_surface` value. This Python table records which endpoint family returns some of those values.

```python
LOCAL = "/v1/compliance/apps/sessions/local"
REMOTE = "/v1/compliance/apps/sessions/remote"

FAMILY = {
    "cowork": LOCAL,
    "cowork_remote": REMOTE,
    "office_agents/excel": LOCAL,
    "office_agents/powerpoint": LOCAL,
    "office_agents/word": LOCAL,
    "office_agents/outlook": LOCAL,
    "office_agents/google_docs": LOCAL,
    "office_agents/google_sheets": LOCAL,
    "office_agents/google_slides": LOCAL,
    "claude_in_chrome": LOCAL,
    "claude_tag": REMOTE,
    "claude_projects": REMOTE,
}
```

**Cowork has two rows.** `cowork` is Cowork in Claude Desktop on the user's machine. `cowork_remote` is Cowork in Anthropic-managed cloud environments, which includes sessions begun on claude.ai web or mobile and cloud runs of Cowork scheduled tasks.

**All seven add-in rows are local.** The four Claude for Microsoft 365 values apply in the Microsoft 365 desktop apps and web apps alike. The three Google values (beta coverage) come from add-ins running inside Google Docs, Google Sheets, and Google Slides.

**Bare `office_agents` needs separate handling.** Without a suffix, the value names no app. The session might come from Claude for Microsoft 365 or from a Google add-in, so code should not guess.

**The Chrome row is partial.** `claude_in_chrome` (beta coverage) marks local sessions from the classic side panel and scheduled shortcuts. A Claude in Chrome conversation can also be a remote session or a chat.

**Two remote rows are not tied to Anthropic-managed environments.** `claude_tag` includes Claude Tag sessions on a self-hosted runner pool. `claude_projects` covers a project's conversation and its threads in the new projects experience, wherever they run. Both are in beta.